**How do I stop my Zoom video element from being too small for HD?**

Give the container minimum dimensions. The Zoom plugin's HD video resolution guide does this with a helper that defaults to a 720 target:

```javascript
function ensureHDContainer(container, targetResolution = 720) {
  const minWidth = targetResolution === 1080 ? 1920 : 1280;
  const minHeight = targetResolution === 1080 ? 1080 : 720;
  
  container.style.minWidth = `${minWidth}px`;
  container.style.minHeight = `${minHeight}px`;
  container.style.aspectRatio = '16/9';
}
```

Passing `1080` sets `style.minWidth` to 1920 px and `style.minHeight` to 1080 px. Any other value produces 1280×720 px. In both cases the helper sets `style.aspectRatio` to `'16/9'`. Size matters because the guide says Zoom's web SDKs scale video down automatically when the container is smaller than the required dimensions.